A security engineer at a games studio wants Microsoft sign-in in Claude Desktop to stop outright on a misconfigured laptop rather than slide over to a browser. His fleet is mixed: some machines run older app builds, and the tools team works on Linux.

Claude Desktop on 3P offers this for the local Microsoft 365 connector through the `microsoftAuthBroker` configuration key. The value `required` makes sign-in fail when the OS identity broker is unavailable, so the refresh token stays held by the broker.

He should not push it yet. Versions before Claude Desktop 1.49585.0 read `required` as `disabled` and fall back to browser-only sign-in, the opposite of his goal. He sets `required` only after every device that receives the configuration is on 1.49585.0 or later. Linux has no broker, so `required` is not supported on the tools team's machines.